**Which apps can get OneSignal set up through Claude Code**

Ten project types can be onboarded onto OneSignal from inside Claude Code. A Unity, Capacitor, Ionic or Cordova project qualifies, as does one built with Flutter, Expo or React Native. Android, iOS and web projects are covered too. That is the list of supported platforms given on the Claude plugin marketplace page for the OneSignal plugin.